Looking at the staging workspace in the Claude Console when you meant to look at production? Changing the current Claude Platform workspace takes two moves. First open any page that belongs to a workspace, such as Files (`platform.claude.com/files`). Then go to the sidebar and select the other workspace with the workspace picker.